To see which cloud recordings a particular Zoom user has between two dates, a request supplies a start date in the `from` query parameter and an end date in the `to` query parameter, both as YYYY-MM-DD. The REST API recordings reference of the Zoom plugin for Claude (in the anthropics/knowledge-work-plugins repository) gives the endpoint for this as List User Recordings:

```bash
GET /users/{userId}/recordings
```